**I'm setting up our team's Claude Console organization. Which role do I give the engineer who needs to manage API keys but shouldn't manage people?**

Give that engineer `developer`. A Claude Console organization has five organization-level roles, and every one of them includes use of the playground:

| Role | What it allows |
| --- | --- |
| `user` | Playground |
| `claude_code_user` | Playground and Claude Code |
| `developer` | Playground and managing API keys |
| `billing` | Playground and managing billing details |
| `admin` | Everything the other four allow, plus managing users |

Only `admin` can manage users, so `developer` matches what you describe. This table holds for Claude Console organizations. A Claude Enterprise organization uses a different set of roles, which includes owners and a primary owner.